**Q: When does Claude Code switch on sec-default by itself, and where does it sit among the plugins?**

sec-default is a mod built into Claude Code, meaning a plugin whose behaviour lives in a hooks module. It keeps an organization's hooks, settings and policy out of reach of the plugins a person installs. The CLI seats it first in the prepend tier, the organization's tier above those user-installed plugins, wherever hooks modules load in any of three situations: on a machine with managed settings or a managed-mcp.json, for a Team or Enterprise organization, or wherever the HIPAA mod is on. In the HIPAA case it sits right behind that mod. This default placement applies unless managed settings define `prependPlugins`, in which case that list determines the prepend tier.